**If your embeddings key came from the Voyage AI platform**

An API key for Voyage AI models can have one of two origins: MongoDB Atlas, where it is called a model API key, or the Voyage AI platform. A developer holding the second kind has a separate path to follow, which is moving the application over to MongoDB's HTTP service for embeddings and reranking. MongoDB covers that move in its documentation under the title "Migrate your applications to use the Atlas Embedding and Reranking API."